**How to store a Slack MCP OAuth credential in a Managed Agents vault (Go)**

Claude Managed Agents keeps MCP server credentials in vaults rather than on the agent. These steps add an OAuth credential, including its refresh details, to a vault that already exists as `vault`. The calls are in the Go SDK's `Beta` namespace.

1. Call `client.Beta.Vaults.Credentials.New` with the vault ID as the positional argument.
2. Choose the `OfMCPOAuth` variant of the `Auth` union and point it at a `BetaManagedAgentsMCPOAuthCreateParams`.
3. Fill in the server URL, the access token and its expiry. The expiry goes through `anthropic.Time(...)`.
4. Complete the `Refresh` block. `TokenEndpoint`, `ClientID` and `RefreshToken` are bare strings, while `Scope` needs `anthropic.String(...)`.
5. Supply the client secret through `TokenEndpointAuth`. One way to do so is the `OfClientSecretPost` variant, which holds a `ClientSecret`.

```go
credential, err := client.Beta.Vaults.Credentials.New(ctx, vault.ID, anthropic.BetaVaultCredentialNewParams{
    DisplayName: anthropic.String("Alice's Slack"),
    Auth: anthropic.BetaVaultCredentialNewParamsAuthUnion{
        OfMCPOAuth: &anthropic.BetaManagedAgentsMCPOAuthCreateParams{
            MCPServerURL: "https://mcp.slack.com/mcp",
            AccessToken:  "xoxp-...",
            ExpiresAt:    anthropic.Time(time.Date(2026, time.April, 15, 0, 0, 0, 0, time.UTC)),
            Refresh: anthropic.BetaManagedAgentsMCPOAuthRefreshParams{
                TokenEndpoint: "https://slack.com/api/oauth.v2.access",
                ClientID:      "1234567890.0987654321",
                Scope:         anthropic.String("channels:read chat:write"),
                RefreshToken:  "xoxe-1-...",
                TokenEndpointAuth: anthropic.BetaManagedAgentsMCPOAuthRefreshParamsTokenEndpointAuthUnion{
                    OfClientSecretPost: &anthropic.BetaManagedAgentsTokenEndpointAuthPostParam{
                        ClientSecret: "abc123...",
                    },
                },
            },
        },
    },
})
if err != nil {
    panic(err)
}
```

Two details are easy to swap by accident. `OfMCPOAuth` and `OfClientSecretPost` hold pointers, written with `&`, whereas `Refresh` is a struct value. The credential's `DisplayName` is also wrapped in `anthropic.String`, although the access token beside it is plain.

Keep `credential.ID`, because a later update of the tokens addresses the credential by that ID.